Fully autonomous operational pipelines supporting thousands of financial advisors across the US are the future that one wealth management AI company sees for its most advanced agents, some of which it expects Claude to power. As the company scales, it anticipates Claude running a larger share of its platform, covering meeting intelligence through to agentic processes. This outlook belongs to Nevis and was stated by its CEO and co-founder, Mark Swan, in Anthropic's case study.